**`{ source: file, path: <path> }` in plugin eval graders**

`{ source: file, path: <path> }` is the `target` (for `regex` graders) or `focus` (for `llm` graders) value that exposes the contents of one workspace file after a `claude plugin eval` run. Use it to grade what the plugin produced. An `llm` judge is shown PNG, JPEG, GIF, or WebP files as images. It refuses other binary files such as `.pptx` or PDF, so render those to an image or write them out as text and grade that. Claude Code v2.1.269 or later is required.

```yaml
---
type: llm
focus: { source: file, path: report.md }
---
The report lists every changed file.
```